During an office network outage, a hobbyist's Zoom bot tried to reconnect in a tight loop and filled his disk with logs. He wants retries that slow down over time and eventually stop.

The Zoom plugin's WebSocket guide, in Anthropic's knowledge-work-plugins repository, recommends exponential backoff with jitter: the wait doubles with each attempt, and a small random amount is added. Its `ReconnectingWebSocket` example uses a 1-second base delay (`baseDelay = 1000`), a 30-second maximum delay (`maxDelay = 30000`) and at most 10 reconnection attempts (`maxReconnectAttempts = 10`).

```javascript
if (this.reconnectAttempts >= this.maxReconnectAttempts) {
  console.error('Max reconnection attempts reached');
  return;
}

// Exponential backoff with jitter
const delay = Math.min(
  this.baseDelay * Math.pow(2, this.reconnectAttempts) + Math.random() * 1000,
  this.maxDelay
);
```

The jitter, `Math.random() * 1000`, adds up to one second, and `Math.min` caps the total at 30 seconds. After ten attempts the example logs an error and gives up.